**Q: My report pulls from the Sheets API and the numbers don't match what I see in the spreadsheet. Which skill in the Automations.app Google Sheets plugin covers that?**

Look at google-sheets-api-read-planning, one of the skills in Google Sheets Skills - Automations.app, a plugin in the Claude marketplace. Its listing gives it two jobs. The first is planning Google Sheets API range reads. The second is debugging authorized reporting when values, formulas, or ranges differ, which is the kind of mismatch you describe. The skill is about reading data, in line with the plugin's overall description, which calls this area "read-only Sheets API planning."